**Another team's script is hammering the plugin endpoints with their own key. Can that really throttle my requests?**

It can. The Plugins API for Claude Enterprise counts its rate limits across all of your organization's keys, so their traffic and yours spend the same 300 reads and 60 writes per minute. Creating a fresh key for yourself would not add any throughput.

The sharing stops at the Plugins API, though. These limits are separate from your organization's other Admin API limits, so heavy plugin traffic does not use up those allowances, and other Admin API calls do not use up the plugin ones.